All items are fetched when a Terraform listing of a memory store has no cap set, and the same happens when the cap is 0. Limiting the fetch means giving a maximum number of items. In the Anthropic Terraform provider, that maximum is the `max_items` argument of the `anthropic_beta_memories` data source. Below, the value 0 leaves the fetch uncapped.

```hcl
data "anthropic_beta_memories" "everything" {
  memory_store_id = "memstore_..."
  max_items       = 0
}
```